`thread` with type `create` begins a new Claude message thread from a summary written by beta threshold compaction. The request sends `system`, `tools`, the headers `message-threads-2026-08-12` and `compact-2026-01-12` again, and the edit with `pause_after_compaction` still `true`. Its first message is an `assistant` message containing nothing but the `compaction` block, without the response's other blocks or any earlier messages. This works on the Claude API, Claude Platform on AWS, and Claude in Microsoft Foundry.

```json
{
  "model": "claude-opus-5-6",
  "max_tokens": 16000,
  "system": "You are a travel planner.",
  "thread": { "type": "create" },
  "context_management": {
    "edits": [{ "type": "compact_20260112", "pause_after_compaction": true }]
  },
  "messages": [
    {
      "role": "assistant",
      "content": [{ "type": "compaction", "content": "[summary text]" }]
    }
  ]
}
```